About two hours a week is the time one healthcare technology company encourages its staff to spend automating their most repeatable work. All 550 of its employees, in every function, received Claude Code in a February rollout, with connections to core systems such as Salesforce, Zendesk and Snowflake. The company is Garner Health, and Anthropic reported these details in an August 2026 article on auto mode in production.